Someone who wants Claude to work with webpages in their browser, whether from a side panel in Chrome, from Claude Cowork, or from Claude Code, is looking for Claude in Chrome. Getting it requires a paid subscription, and five plans qualify: Pro, Max, Ultra, Team, and Enterprise. All three surfaces (side panel, Cowork, Claude Code) are ways of using the same feature.